**After upgrading I noticed a `principal_groups` table. Isn't that the same as the groups in `principal_emails`?**

They differ in content and in how the retention clock runs. From gateway v2.1.317, the Claude apps gateway's `principal_groups` table records the identity provider (IdP) groups in each principal's tokens by UTC day, while `principal_emails` holds the last-seen groups alongside email and display name. Both tables contain PII, and both use `admin.identity_retention_days`, 90 by default. For `principal_groups` the window is counted from the row's own day, whereas `principal_emails` counts from the principal's last activity. The gateway's hourly sweep applies both windows.